**Does the Slop Test show an actual before-and-after, so I can see what a fixed email looks like?**

Yes. The Slop Test in the outreach-composer skill of Anthropic's small-business plugin includes a worked rewrite with made-up people and companies: Ray Okonkwo of Okonkwo Mechanical writes to Dana at Ridgeline Property Group. The original cold email fails every check, and the revision is less than half as long. Its opener becomes a real fact, "Saw you filed for the Kellogg Street building." The credentials turn into a specific claim about comparable customers, namely six other property managers in the area. The ask becomes answerable: "Worth 10 minutes Thursday?" No banned phrase remains, and the message uses Ray's own greeting, sign-off, sentence length and his phrase "straight answer."